The function `sampling_loop` is Anthropic's simplified Python SDK example of an agent loop for Claude's computer use toolset (`computer_toolset_20260801`). It accepts a model name, a message history and an iteration limit that defaults to 10, and it makes one Messages API call per iteration with `max_tokens=4096`. `TOOLS` declares only the computer use toolset.

```python
def sampling_loop(model: str, messages: list[MessageParam], max_iterations: int = 10):
    for _ in range(max_iterations):
        response = client.messages.create(
            model=model,
            max_tokens=4096,
            messages=messages,
            tools=TOOLS,
        )
        messages.append({"role": "assistant", "content": response.content})
        tool_results = process_tool_calls(response)
        if not tool_results:
            return messages
        messages.append({"role": "user", "content": tool_results})
    return messages
```

Both exits, no further tool use and an exhausted limit, return `messages`.